Sofia manages a steady pool of seven machines for Claude Code cloud sessions at a publishing house. She is adding an alarm for when too many drop out and doesn't know what number should count as too few.

Her machines are a fixed fleet of runners, which execute sessions in a Claude Code self-hosted environment, in public beta on Team and Enterprise plans. The Prometheus alert `ClaudeRunnersBelowFloor` compares the count of registered, scraped runners with a floor, the `2` in its `expr`:

```yaml
expr: (count(claude_code_self_hosted_runner_info{namespace="claude-runners"}) or vector(0)) < 2
for: 10m
```

The floor should be about half the replica count, rounded up. With three replicas the `2` stays, and the alert fires when one runner or none is left. For seven replicas Sofia sets `4`, so it fires once three or fewer remain for 10 minutes. The rule is unsuitable for on-demand runners, whose count follows demand.